The agent behind Pendo's Novus receives MCP tools every time it runs on top of a customer's codebase, and these tools let it talk to the underlying Novus data. Chief AI Officer Zain Lakhani illustrated this with a checkout page: the agent would also know that the page gets a thousand clicks a day while funnel conversion to order confirmation is only 3%. The agent looks at click data, session replays and funnel metrics, then reviews the code files between those steps to find fixes.